`unSubscribeWithView` ends a Canvas API screen share subscription in the Zoom Video SDK on Windows. The Zoom plugin guide's example first looks for the share action in `activeShares_`, its map of active shares, and returns if it is absent. Otherwise it calls the method with the window handle when the canvas isn't null, then erases the entry:

```cpp
auto it = activeShares_.find(pShareAction);
if (it == activeShares_.end()) {
    return;  // Not subscribed
}

IZoomVideoSDKCanvas* shareCanvas = pShareAction->getShareCanvas();
if (shareCanvas) {
    shareCanvas->unSubscribeWithView(shareWindow_);
}

activeShares_.erase(it);
```